When a Claude model and effort setting misses the quality floor by less than the eval's noise bar, a cost-reduction search runs it again before moving on to higher effort. The miss could be noise, and the setting might be good enough. Getting this wrong costs less than accepting a lucky pass, because the only consequence is one step rightward in the model × effort grid. The error that this re-test guards against is the false fail.